Developers who pair Claude Code with Claude in Amazon Bedrock, which runs on the AWS-managed `bedrock-mantle` endpoint, should use the most recent Claude Code release. The recommendation is the latest version, whichever that is at the time. Bringing an older installation up to date takes one command, `claude update`.

```bash
claude update
```